Choppy writing after a move to Claude Fable 5.2 may trace back to the prompt. If the instructions include a hard cap on how long a sentence may be, that rule is a possible cause, because this model adheres closely to style rules. Close adherence to style instructions is one of the Claude Fable 5.2 behavior differences that show up even when the application code stays the same and only the prompts are reused.